**I installed the whole Claude Desktop app, so surely importing my claude.ai history is built in and needs nothing else?**

Not quite. Claude Desktop on third-party (3P), which runs against your organization's own inference provider, passes every claude.ai import through a helper program called the Claude CLI binary. That same program runs your conversations. The app fetches the version of the binary that it needs as a separate download, and it does so when you begin a new conversation or task. The exception is an organization that deploys the offline installer, where this separate download doesn't apply. In other deployments, having the app installed doesn't mean that the right version of the binary is already on your computer.